**`BetaMemoryTool20250818CreateCommand` (Claude Platform, beta Messages API)**

`BetaMemoryTool20250818CreateCommand` is the `create` command of the memory tool in the beta Messages API. Apart from the `command` identifier, it has two string fields. The `path` field says where the file should be created, and the `file_text` field holds the content to write to that file.

```json
{
  "command": "create",
  "path": "notes/plan.txt",
  "file_text": "Draft the outline first."
}
```